**Q: Is there any security risk in leaving `/ship` or `/steward` watching a pull request on a repo with lots of collaborators?**

Yes, and it reaches your own machine. In Claude Code, a watch is the ongoing work where Claude checks the pull request from your session and pushes fixes. Anyone who can merge to the base branch, or who can push to your branch, can run programs on your computer with your credentials.

For that reason, start a watch only where you trust every person in both groups. Before typing `/ship` or `/steward`, find out who has merge rights on the base branch and who can push to your branch. If that list includes someone you don't trust, don't run a watch there.